**Q: Can I use a `PostToolUse` hook in Claude Code as a safety net, so that rejecting a bad edit cancels it?**

No. `PostToolUse` hooks can't undo actions, because the tool has already executed by the time they run. The edit is written or the command has run, whatever the hook returns.

The event suits follow-up work, such as formatting an edited file or sending the event to an audit service. To stop a call before it runs, use a `PreToolUse` hook, which can deny the tool call.